A plant manager reviewing the quoting process asks what happens when someone says no partway through, or when a job is ruled out early.

The rfq-to-quote skill of the Claude for Manufacturing plugin covers three cases. If a hard disqualifier fires at step 3, the chain stops before step 4, where questions would go to the customer; the inquiry stays open and the estimator may override. If the estimator declines at Gate 2, the bid/no-bid confirmation, `quote-build` blocks, and reopening is a new decision, not a quote. If the estimator declines the model at Gate 3, no geometry-derived hours are used. The model is corrected and re-confirmed, or the operation list is confirmed from the rungs of the hours ladder that remain, and only then is the line priced.